A father notices that his daughter, a first-year law student, avoids AI tools entirely. She worries that leaning on them would be dishonest and would leave her weaker at legal reasoning, yet she also fears falling behind classmates when job applications begin. He wants to suggest something that takes both worries seriously.

AI Fluency for students, a course on Claude Academy, is built around this dilemma. The central question it addresses is how a student can use AI to genuinely improve their learning and career success without compromising their own growth and integrity. That covers both sides of her hesitation: the benefit she might miss and the development she wants to protect. He can point her to the course, which approaches the question through practical applications in academic work and career planning.